# Glossary: four terms for on-demand compaction in the Claude API

On-demand compaction (beta `compact-2026-09-04`) lets a client ask the Claude API to summarize messages it has already sent. The beta header goes on the compaction request and on every request that carries the resulting block.

**`compaction` block.** The signed summary returned by a request that sets `"compaction": {"type": "summarize"}`. It is not tied to the model that wrote it: every model that supports the beta accepts it, alongside whatever `system` or `tools` a later request sends. Being accepted says nothing about whether earlier thinking still verifies, because that test has stricter conditions.

**Adoption.** The first request sent after the block arrives. It removes from the start of the history exactly the messages that the compaction request carried and puts the block in their place, at the front.

**Kept turns.** Everything appended to the conversation since the compaction request. These turns remain in the adopting request together with their thinking, and that thinking continues to verify. The block can precede them as a separate `assistant` message or sit inside the first kept message as its first content block. The API takes either layout, but the request-comparison script `prefix_diff.py` checks the kept turns only when the block is a message of its own.

**`tool_changes`.** A field on the block that holds the net tool changes made within the summarized messages. The block records it when the compaction request also carried the `inline-tools-2026-09-15` beta header. Those changes then carry over with no re-declaration, provided the block goes back unmodified and that header accompanies every request that includes it. A block that lacks the field carries no tool changes, so the client declares them again.